Teams that want to hand code work to Claude in Slack need Claude Tag connected to GitHub. That takes two actions in order: link the GitHub organization, then grant repositories. During Claude Tag setup, a skippable **Connect GitHub** step follows Slack workspace pairing if the installation hasn't happened yet. What gets installed is the Claude GitHub App, and installing it is restricted to owners of the GitHub organization.